**API key and Slack traffic under Only selected roles**

*Since we narrowed Inference hooks to a few roles, our AI security server sees nothing from Claude Tag in Slack. I assumed role limits only affected people. Is something broken?*

That is the expected behavior. In a Claude Enterprise organization, setting **Inspect** to **Only selected roles** means inspection applies only to members who are set to **Custom roles** and hold a selected role. A request with no member behind it goes uninspected while that setting is active.

Claude Tag conversations in Slack fall into this group, and so do requests made with API keys. A pilot run with **Only selected roles** therefore tells you nothing about how your server would rule on either kind of traffic.